An analyst at a media conglomerate has collected a separate credential from the Owner of each of six brands, each with its own linked Claude Enterprise organization. Her script loops through all six to gather Claude activity, and every new brand means chasing another credential.

These are keys for the Claude Compliance API, which pulls activity feed events, chat data, and file content programmatically. Each reaches only one brand because keys that Owners create at Organization settings > API are limited to their own organization. The conglomerate's parent organization is enrolled in Centralized Management, which offers a simpler route: a parent Owner goes to admin.claude.com > API keys and creates a key covering every linked organization. She should ask a parent Owner for such a key. That same page is where a parent Owner turns the Compliance API on.